A backend developer, Siobhan, is confused. On her managed laptop, the connectivity test to the company's Git server passed, yet when Claude Code tries to pull a private repository the sign-in fails.

Both results are consistent under Claude Code's example `settings-hipaa.json` from the anthropics/claude-code repository. The test is this command, with the real Git host substituted:

```
curl -I https://github.example.com
```

The HIPAA settings example README says a successful response shows reach only: the host is in `sandbox.network.allowedDomains`, so a sandboxed command can contact it. Signing in is a separate matter. `git` against a private repository can still fail to sign in, because the file hides SSH keys, `~/.git-credentials`, `~/.netrc`, the GitHub token variables, and the `gh` configuration from sandboxed commands. Siobhan's sandboxed `git` can reach the server without being able to see those credentials.